# One budget for thinking and reply

Effort is the setting that governs how much work Claude Fable 5.1 puts into a response, and its levels include `low`, `high`, `xhigh` and `max`. At `xhigh`, and more so at `max`, the model can think for longer before the first word of its reply appears.

A particular cost arises when one request calls for a long deliverable, such as a multi-section document, a large table or a complete code file. Claude Fable 5.1 might draft much of that material in its thinking and then produce it a second time as the reply. The user waits longer and more output tokens are spent.

The `max_tokens` parameter explains why this matters beyond cost. Thinking and reply count toward the same limit, and a response that reaches the limit before the reply is finished arrives cut off. A value sized only for the expected reply can therefore be too small at `xhigh` or `max`. It has to leave room for both parts.

Running such requests at `high`, the recommended starting point, is the simplest approach. A move to `xhigh` or `max` is justified only where a quality gain has been measured.

Where the higher level is warranted, a note appended to the end of the user message makes the thinking much shorter on prose and code requests. It states the request's real `max_tokens` value, for example 64,000, as the single limit, and includes this warning:

```text
Composing an entire output or deliverable in full as reasoning and then again as a reply would double the length of the turn without improving the result, so don't do that.
```

The note then directs reasoning toward understanding the request, checking the inputs the answer depends on, and settling structure and other difficult decisions.